# Troubleshooting Claude Code: display, clipboard and editor names

**Symptom: characters look garbled in the VS Code terminal.**
Disable terminal GPU acceleration, or run `/terminal-setup`. Claude Code 2.1.161 (June 2, 2026) added a tip for VS Code that suggested exactly these two remedies for garbled glyphs.

**Symptom: Windsurf is missing from the `/ide` menu.**
Look for Devin Desktop. The editor was rebranded, and Claude Code 2.1.162 (June 3, 2026) followed by renaming Windsurf to Devin Desktop in three places: the `/ide` menu, `/terminal-setup` and `/scroll-speed`.

**Symptom: middle-click does not paste text copied in fullscreen mode on Linux.**
Check the version and the clipboard utilities on the machine. Claude Code 2.1.161 (June 2, 2026) changed fullscreen mode to use `wl-copy`, `xclip` or `xsel` on Linux when they were available. It also began copying to two destinations, the clipboard and the PRIMARY selection, which is the one used for middle-click paste.

**Symptom: an answer from `/btw` loses its formatting when pasted elsewhere.**
Press `c` on the answer. Claude Code 2.1.163 (June 4, 2026) gave `/btw` a "c to copy" shortcut that placed the raw markdown of the answer on the clipboard, so that the formatting survived the paste.

For any of these symptoms, `claude --version` shows whether the installed version is recent enough to include the change.